**About to add my first JWT bearer credential to Claude Tag from Python. Which values in this call could be rejected for size?**

```python
from pathlib import Path
import anthropic

client = anthropic.Anthropic()

credential = client.beta.organization.claude_tag.bundles.credentials.create(
    "capp_011CZkZjLP1cWxj5EtMmdgbq",
    display_name="Customer records",
    allowed_hosts=["crm.example.com"],
    auth={
        "type": "oauth2_jwt_bearer",
        "private_key": Path("private-key.pem").read_text(),
        "token_endpoint": "https://login.example.com/oauth2/token",
        "issuer": "crm-client",
        "audience": "https://login.example.com",
    },
)
```

Every `auth` setting besides `type` has a bound in the Claude Tag API (beta, Claude Enterprise only). `private_key`, the RSA key that signs the JSON Web Token (JWT), can be up to 65,536 bytes. `token_endpoint`, `issuer` and `audience` are each limited to 4,096 bytes, and so are the optional `subject` and `scope`. If you add `jwt_lifetime_seconds`, which sets how long the JWT stays valid, it must be from 1 to 3,600; it defaults to 300. Going outside any of these returns `400` with no error code.